**Following what a Managed Agents session is doing**

To watch a Claude Managed Agents session, your code branches on each event's `type`. Text replies arrive as `agent.message`, use of a tool like bash as `agent.tool_use`, requests for your own tool as `agent.custom_tool_use` (which has an `id` alongside `name` and `input`), and an idle session as `session.status_idle`. The Python SDK delivers these through the beta method `client.beta.sessions.events.stream`, opened in a `with` block with your `BETAS` values:

```python
pending_tool_calls = {}
with client.beta.sessions.events.stream(session.id, betas=BETAS) as events:
    for event in events:
        if event.type == "agent.custom_tool_use":
            pending_tool_calls[event.id] = event
        elif event.type == "agent.tool_use":
            print(event.name, event.input)
        elif event.type == "session.status_idle":
            break
```